**The 4 KB of GitHub request and response bodies Anthropic can keep**

Up to the first 4 KB of a request body, and up to the first 4 KB of its response body, can be retained by Anthropic when a self-hosted Agent Proxy relays GitHub traffic to it. The retention covers Claude Tag sessions, plus any sessions and Claude Tag routines they start. The record holding this content is a network event, which Anthropic can keep for requests through the proxy as a best-effort measure.